**The `manifest` and `consent` commands of claude-for-msft-365-install**

`/claude-for-msft-365-install:manifest` and `/claude-for-msft-365-install:consent` are two commands in Anthropic's `claude-for-msft-365-install` plugin, the admin tooling that configures the Claude Office add-in to call an organization's own cloud. The `manifest` command generates the customized add-in manifest XML. The `consent` command produces the Azure admin consent URL for the add-in's app registration.